Credits in the user's Perplexity account are what pay for usage when a dashboard is handed off from Claude to be rebuilt in a Perplexity thread. Although the handoff begins in Claude's Share > Export > Send to menu, the billing falls on the Perplexity account. That billing arrangement applies to the Claude marketplace plugin named Perplexity Computer.